# Briefing: Who Writes and Who Reads the Claude for Manufacturing Profile

The Claude for Manufacturing plugin stores plant settings in a config profile whose headings act as a contract between skills. Several entries have a named writer, a named reader or both.

**Approved suppliers.** Step 8 of the `onboarding` skill produces the `### Approved suppliers` table, and `supplier-quote-request` reads it to build its candidate list. The columns are Commodity, Approved and Notes:

```markdown
| Commodity | Approved | Notes |
|---|---|---|
| 4140 bar | VEND-3310, VEND-3402 | |
| Black oxide | VEND-5120 | single source |
```

Where a commodity has just one approved supplier, as black oxide does in this example, it is marked single source. The supplier skills can then flag the situation rather than discover it.

**Floor layout.** The optional `### Floor layout - <site>` section has exactly one author: the setup turn of `daily-production-report`. It is written once the person has confirmed each machine, following `shared/contracts/floor-layout.md`.

**Commercial rates.** Labor rate, burden rate, margin rules and the downtime cost per hour derived from them are commercially sensitive, yet they are stored rather than handled like credentials. Their readers explain why. A credential is used opaquely and never displayed, whereas the cost-basis sheet in `quote-build` and the priced downtime in `daily-production-report` both need the actual value.

Rates reach those skills by one of two routes, and `shared/secret-config.md` holds the full rule. One is an `MFG_*` environment variable, which takes precedence whenever it is set. The other is a confirmed rate in the `## Plant rates` file, which onboarding step 10 writes after the plant has seen the figure and said yes. People working in Cowork have only the `## Plant rates` route.